Brand-style, a skill in Anthropic's Small Business plugin, tells Claude to begin by reading the `## Business context` block, where the business profile is kept. If Brand colors, Logo or Output preference are already stored, Claude is to play them back in plain words first, for example: "Right now your pages use a deep green and cream with your leaf logo, and you get visual pages. What's changing?" If nothing is stored yet, as on a first run (usually inside the `smb-onboard` onboarding skill), it skips straight to capturing the brand.